# Worked example: sizing a plugin eval case that calls agent mocks

A Claude Code plugin author has a skill that makes roughly 55 MCP tool calls per task. Under `claude plugin eval`, runs use mocks in place of the plugin's real MCP servers by default, and this author's mocks are declared `type: agent`. Runs of the case abort with score 0 and the reason "mock call budget exceeded".

**Finding the budget.** All `type: agent` mocks in a run draw from a single call budget, equal to four times the case's `max_turns`. The case leaves `max_turns` at its default of 10:

4 × 10 = 40 calls

The case's `mock budget` progress line prints this figure. Call number 41 goes past the budget and aborts the run. Recorded answers give no relief, since calls served from `.replay/` recordings are counted as well.

**Choosing a new value.** Covering 55 calls takes at least 14 turns (4 × 14 = 56). The author picks 20 for headroom, which yields 80 calls.

**Checking the clock.** A run also has a time limit, 300 seconds by default. This task sometimes needs longer, so the author raises `timeout_seconds` in the same case:

```yaml
max_turns: 20
timeout_seconds: 600
```

**Controlling spend.** Each eval run is a real model call charged to the author's plan usage or API bill. The right ceiling for cost is the `--max-cost-usd` flag, rather than small `max_turns` and `timeout_seconds` values. A small `max_turns` would also shrink the mock budget again, because one is derived from the other.